A refusal in Claude Code that begins `Plugin "<name>" was not installed:`, `Plugin "<name>" was not uninstalled:`, or `Plugin "<name>" was not updated:` can continue by saying that `installed_plugins.json` holds a record this version cannot read. Those three prefixes come from `claude plugin install`, `claude plugin uninstall`, and `claude plugin update`, in that order, and each of them declines to act while such a record exists. The same text appears as a `Note:`, without a refusal, in the output of `claude plugin list`.